With a meeting at eight the next morning, Lucía has no use for a general summary of a company's quarter. She needs to know why the shares moved and which parts of her spreadsheet to open first.

Claude Cowork produces a brief built for this. After pulling the release and transcript through the S&P Global connector and reading her model from an attached folder, Claude covers three things: what moved the stock, where her forecast was off, and the exact cells to look at when she opens the workbook.

In an example for a company called ACME, the brief lists revenue of $2.72B and names gross margin, 45.7% against her implied 42.4%, as the driver. It then flags Assumptions!C7, meaning cell C7 on the Assumptions tab, where FY28E gross margin sits at 43.0% although management didn't guide FY28 on the call.